**Is `--max-cost-usd` a hard spending cap?**

*I set `--max-cost-usd 20` on `claude plugin eval` in Claude Code, so the run can never go past $20, right?*

Not quite. The ceiling is checked before each run starts. Once it is spent, nothing further starts, but runs already under way still finish, so spend can pass the ceiling by those runs.

The option also limits the run's list-price cost estimate, not your plan usage. By default there is no ceiling at all.

```bash
claude plugin eval . --max-cost-usd 20
```

If the ceiling leaves any run unstarted, the command exits 2 with partial results, which lets a CI job tell that outcome apart from a failed suite (exit 1).